The Taplio plugin for Claude, which manages a LinkedIn account through conversation, has four built-in guided workflows. "Post now" goes from an idea to a queued draft in one exchange. "Performance debrief" covers what worked this month and what to do next. "Build a series" pulls inspiration from Taplio's database of 5M+ viral posts, a figure Taplio gives. "Plan your week" produces a full week of content, drafted and scheduled.